A systems administrator at a clinic has built a local MCP server in Python for booking meeting rooms, and Claude Code starts it over stdio (standard input and output). He wants a running record of what each tool is doing, but his `print()` statements don't show up while the server runs.

Python's `logging` module is the way to log from a stdio MCP server built with the MCP Python SDK. Standard output, where `print()` writes, can carry only MCP messages. The `logging` module writes each line right away to standard error, a separate output that apps can show as the server's log. He sets it up once and calls the logger from his tools:

```python
import logging

logger = logging.getLogger(__name__)

# Inside a tool:
logger.info("Searching rooms")  # goes to standard error right away
```